**Sending people to Claude's approval page with no page in between**

A developer adding the beta sign-in with Claude option to a remote, Verified MCP connector may want no extra screen after a person selects **Continue with Claude**. That design is allowed. The authorization server doesn't have to render a page of its own at this point and can forward the person directly to Claude's approval page, where the connector's OAuth app and its requested details appear. The requests that qualify for this shortcut are the ones that include `idp_hint=claude`.